**What `citations.enabled: true` changes in the response**

Setting `citations.enabled` to `true` on a `search_result` block (your own content, sent to the Claude Messages API with a source and title) makes Claude attach citation references to the answer's text blocks that use that result. Search results are available on every Claude model, `claude-opus-5-6` included, and citing needs no special prompt. A prompt that asks for JSON only may yield few citations or none. A reference looks like this:

```json
{
  "type": "search_result_location",
  "cited_text": "Rate Limits: The API allows 1000 requests per hour per key.",
  "source": "https://docs.company.com/api-guide",
  "title": "API Documentation",
  "search_result_index": 0,
  "start_block_index": 1,
  "end_block_index": 2
}
```